MDN is the official MDN Claude Connector, an integration listed in the Claude marketplace. According to its listing, the connector provides up-to-date search and retrieval of two bodies of material: MDN's web platform documentation and MDN's Browser Compatibility Data. The listing's short tagline condenses this to "Search & retrieval of MDN docs & browser compat data," and the marketplace page offers an "Add to Claude" link.